"Engineers, agents, and Black Friday: what Shopify learned at peak," a webinar listed on claude.com for December 3, 2026, belongs to the Guest Lecture Series on Engineering Leadership. Its speaker is Shopify's Farhan Thawar. The listing carries a disclaimer about who is speaking for whom: "The speaker's views are their own and don't represent Anthropic."